**Q: One supply invoice, three open jobs, no idea how it divides. What does Claude do under the ap-processor skill?**

It is told not to split the cost evenly. The ap-processor skill in Anthropic's Small Business plugin gives the bad example of a USD 3,400 supply invoice coded as USD 1,133 to each of three jobs. The instruction instead is to code the whole amount to the most likely job, flag it as unsplit, and ask the owner. The skill reasons that an invented allocation is indistinguishable from a real one three months later, when the owner is trying to work out why a job lost money. As the skill puts it: "A flagged single coding gets fixed. A tidy fake split never does."